`claude://code/new` accepts several parameters in one link. This example for the Claude mobile app on iOS or Android combines three of them:

```
claude://code/new?q=Fix%20the%20failing%20test&repo=anthropics%2Fclaude-code&branch=main
```

It opens the new-session composer for Claude Code with "Fix the failing test" as the prefilled text (`q`), anthropics/claude-code as the GitHub repository (`repo`) and main as the branch (`branch`). The account needs Claude Code access, and `repo` is ignored if that repository isn't in the user's connected GitHub account.